**Finance asked whether benchmarking our Claude API cost fixes is free, since it's not production traffic. What do I tell them?**

Tell them it is billed. Each run that exercises the model is real Claude API spend. That includes the baseline run, which establishes what you pay today, and the validation pass for every lever, meaning each individual cost change such as prompt caching or lower effort. Testing four levers involves paying for a baseline plus a validation pass for each of the four.

This expense should shape what you test. A lever whose potential savings are a small fraction of the bill, or wouldn't repay the runs and effort needed to validate it, doesn't earn an eval cycle. Get approval for the expected cost before anything runs.